**Usage by tool table for Claude directory connectors**

Usage by tool is a table in the Claude directory developer portal that covers a published remote MCP server's top 15 tools by call volume. For each tool it shows 7-day calls, the overall error rate, and the tool-result error rate, which concerns errors that a tool returns in its own result. The metrics are in beta, are computed daily from directory usage, and can lag by up to 24 hours. Any tool row with fewer than 5 calls is omitted.